Every action fails, or Claude reports that it can't read or change the Google Doc, Sheet, or Slides file you have open. With the beta Claude for Google Workspace extension, try a browser window that holds a single Google sign-in; a separate Chrome profile works for this. Load the file there and start Claude again from Extensions. The problem usually traces back to a browser signed in to more than one Google account.